A climbing gym's membership agent notifies a small web handler whenever it pauses. The handler acts on any request that reaches its URL, and it is the developer's only way of learning about a pause.

That setup lacks both safeguards that webhook monitoring needs in Claude Managed Agents (beta). A webhook is a notification delivered to your endpoint, such as `session.status_idled` when a session goes idle.

1. Verify the signature on each delivery. The gym's handler should do this every time, for every webhook it subscribes to.
2. List your sessions on a schedule and check the idle ones. You can miss a delivery, and the scheduled listing finds a paused session even when its notification never reached you.

If the sessions use async tools, the scheduled check should also cover `running` sessions, since calls there can wait for your answer.